**`file_text` in the `create` command**

`file_text` holds the content that gets written to a new file when Claude issues `create`, one of the commands of the text editor tool (`str_replace_based_edit_tool`) in the Claude Messages API. Its companion `path` says where the new file should be created. A test module for `primes.py` begins this way, shortened here:

```json
{
  "command": "create",
  "path": "test_primes.py",
  "file_text": "import unittest\nimport primes\n..."
}
```

The tool is client-side, so the application performs the write in its own environment.